**Can someone attest on the Security posture page without being an Owner?**

*I'd like our security lead to attest on the Security posture page in claude.ai, but I don't want to promote her to Owner. Is there another way?*

Yes, a custom role can give her the ability to attest while she stays a non-Owner. On the Security posture page, a member's role decides three things: whether that member can see the page, whether they can attest on it, and whether they can turn it off and on. Check one precondition first. Security posture has to be available to your organization, because no role grants access to the page otherwise.